Permanent Ban is level 4, the last of the consequence levels in the Code of Conduct for Anthropic's anthropics/claude-code-action repository. It applies when someone demonstrates a pattern of violating community standards, including sustained inappropriate behavior, harassment of an individual, or aggression toward or disparagement of classes of individuals. The consequence is a permanent ban from any sort of public interaction within the community.